The Default permissions of the Claude Desktop Microsoft 365 connector are eight Microsoft Graph delegated permissions already selected under **Access** when an administrator first opens the **Microsoft 365** card on the Claude for Government Config page: `Mail.Read`, `Mail.Read.Shared`, `Calendars.Read`, `Calendars.Read.Shared`, `Files.Read.All`, `Sites.Read.All`, `Chat.Read` and `OnlineMeetings.Read`. Together they give read-only access to the member's mail, calendar, files, sites, Teams chat and online meetings. They must still be added and approved on the Microsoft Entra app registration.